**Experienced Python developer here. My understanding is that commerce-agents uses ruff and pytest, and that skill descriptions shouldn't include example user phrases. Correct?**

Correct on both counts. The conventions in the CLAUDE.md of anthropics/commerce-agents call for Python 3.11+, `ruff` (with a root `ruff.toml`), `pytest` (with a root `pytest.ini`), type hints and `pydantic` schemas. The web apps are written in Next.js and TypeScript. Three more conventions cover the text that describes the agents' skills and tools. A skill description names the request class, meaning the kind of request the skill handles, and contains no sample utterances. A tool description says when the tool applies. Examples stay schematic.